After rolling out Claude Desktop 20.3155.0 on third-party (3P), an administrator expected plugins on his team's SSH hosts and in WSL to start updating themselves. From that version, or from 19.39161.0 with the Enterprise Admin Console, Claude Code updates plugins installed on Linux or macOS SSH hosts and in WSL without asking. On his fleet nothing changed, and he suspects a bug.

His own restrictions are the first thing to check. Claude Desktop doesn't turn on these remote updates under restrictions such as:

- `allowedWorkspaceFolders`
- `blockReadsOutsideWorkingDirectories`
- `allowedPluginMcpServers`
- `isLocalDevMcpEnabled` set to `false`

His configuration sets `isLocalDevMcpEnabled` to `false` so that users can't add local MCP servers, and that explains the result. A plugin updated by a local Code session can still reach an SSH host, since Claude Desktop copies the device's enabled plugins there when an SSH session starts.